**How to show rate limit usage in a Claude Code status line**

A Claude Code status line is a shell command that reads session JSON from stdin and prints text for the bar at the bottom of Claude Code. These steps add usage limits to it.

1. **Check that you receive the data.** The `rate_limits` object is sent only to claude.ai Pro, Max and Ultra subscribers, or to a user behind a Claude apps gateway that sets a spend limit for them. Even for those users, it is missing until the first API response of the session.

2. **Pick a window.** There are at most three. `five_hour` and `seven_day` each carry `used_percentage` and `resets_at`. `spend_limit` (Claude Code v2.1.251 or later) carries those two plus `used_usd`, `limit_usd` and `period`, such as `"monthly"`. Those last three can be absent and need v2.1.284 or later on both Claude Code and the gateway.

3. **Read each window separately.** One window can be absent while another is present, and Claude Code removes a window after its `resets_at` time has passed. The `// empty` fallback in jq outputs nothing when the value is missing:

```bash
#!/bin/bash
input=$(cat)
five=$(echo "$input" | jq -r '.rate_limits.five_hour.used_percentage // empty')
week=$(echo "$input" | jq -r '.rate_limits.seven_day.used_percentage // empty')
line=""
[ -n "$five" ] && line="5h ${five}%"
[ -n "$week" ] && line="$line 7d ${week}%"
echo "$line"
```

4. **Apply the same care elsewhere.** Other fields in the payload can be omitted too, and some arrive as `null`. Access omitted fields conditionally, and give `null` values a default.